**I wrote a value into our hosted config for a key marked "Set automatically", and it isn't taking. How do I override it?**

You can't override it by writing a value there. For Claude Desktop on third-party (3P) deployments managed from the Enterprise Admin Console, "Set automatically" means that Anthropic fills the key in for you. The value is taken from your organization's own settings, such as its name or its built-in browser settings, and this happens each time an app downloads the configuration.

Anything you write for that key in the hosted configuration has no effect. The marking appears in the hover text of the key's "Admin Console" badge and in the key's entry.